Midway through the afternoon, an operations lead edits a settings file for his sandbox service and reaches for the restart command. A colleague's agent is still in the middle of a long task on the same host. Should he wait?

He should. The host runs `openshell/`, the self-hosted sandbox demo in anthropics/claude-quickstarts that places each Managed Agents session in an NVIDIA OpenShell sandbox. The service is the OpenShell gateway, configured in `~/.config/openshell/gateway.toml`. Restarting the gateway stops every running sandbox, his colleague's included, so the demos' runbook says to restart it when no session is live.

Once the session has ended, he restarts it on Linux with:

```
systemctl --user restart openshell-gateway
```

On macOS the command is `brew services restart openshell`.